**How to write a manual tool loop with the Anthropic Java SDK (beta Messages)**

One round of tool results may not end the exchange, because Claude can request further tools once it has seen them. A hand-written flow therefore repeats until the stop reason is something other than `BetaStopReason.TOOL_USE`. In the code below, `createParamsBuilder` is a beta `MessageCreateParams.Builder` that already holds the model, tools and user message, and `callTool` is your own method that runs a tool and returns its result object.

```java
BetaMessage response = client.beta().messages().create(createParamsBuilder.build());

while (response.stopReason().map(BetaStopReason.TOOL_USE::equals).orElse(false)) {
    List<BetaContentBlockParam> toolResults = response.content().stream()
        .flatMap(contentBlock -> contentBlock.toolUse().stream())
        .map(toolUseBlock -> BetaContentBlockParam.ofToolResult(BetaToolResultBlockParam.builder()
            .toolUseId(toolUseBlock.id())
            .contentAsJson(callTool(toolUseBlock))
            .build()))
        .toList();

    createParamsBuilder
        .addMessage(response)
        .addUserMessageOfContentBlockParams(toolResults);

    response = client.beta().messages().create(createParamsBuilder.build());
}

response.content().stream()
    .flatMap(contentBlock -> contentBlock.text().stream())
    .forEach(textBlock -> IO.println(textBlock.text()));
```

1. Pick out the tool calls by flat-mapping each content block through `toolUse().stream()`.
2. Run each tool and wrap its output. `contentAsJson(Object)` takes the result object, and `toolUseId` ties it to the call that asked for it.
3. Append Claude's reply with `addMessage(response)`, leaving it exactly as received, thinking blocks included.
4. Append a single user message that has one tool_result for every tool_use block.
5. Send the rebuilt parameters and test the stop reason again.

After the loop exits, the same streaming pattern with `text().stream()` and `textBlock.text()` yields the final answer. On JDK versions without `IO.println`, use `System.out.println`.